**Q: We already have an eval for our Claude-powered app and it prints a score. What's left to check before we start tuning against it?**

Prove two things before the first round of hill-climbing, the loop of changing the app and re-running the eval.

First, confirm that the mechanism you plan to tune is actually wired in, so edits to it reach the runs being scored. Second, recompute the headline number from the raw per-case results and confirm that it matches what the eval reports.

A printed score establishes neither. Skip these checks and you may spend rounds tuning a disconnected mechanism or chasing a mis-aggregated number. In both cases you "improve" an artifact of the measurement and ship nothing of value to the app.